Anthropic's xlsx skill, in the anthropics/skills repository, matches each spreadsheet job to a tool. Creating or editing a workbook with formulas and formatting goes to `openpyxl`. Moving bulk data in or out goes to `pandas`, through `read_excel` and `to_excel`. A quick look at a sheet uses the command `markitdown file.xlsx`. Reading a spreadsheet model so that both its formulas and its values are available takes two `load_workbook` passes.